**Sessions on our Claude Code self-hosted runners show "The server has refused to renew this session's access to the model". Can the runner stop posting that?**

It can. Set this variable in the runner's environment:

```
CLAUDE_RUNNER_DISABLE_RENEWAL_WARNING=1
```

With the value `1`, the runner doesn't post `The server has refused to renew this session's access to the model` in a session. After each refusal, it waits until the next scheduled renewal before asking again.

The variable is unset by default, is read from the environment only, and requires Claude Code v2.1.319 or later. Self-hosted environments, which run Claude Code cloud sessions on your own hosts, are in public beta on Team and Enterprise plans.